A hash is all that state needs to hold for a skill file, provided the file is referenced by its disk path. Text placed inline with `content` is written to Terraform state in full, in plain text. With the beta Anthropic Terraform provider, the way to avoid that is to set `source` in place of `content` in the `file` block of the `anthropic_skill` resource:

```hcl
file {
  path   = "report-skill/SKILL.md"
  source = "skills/report-skill/SKILL.md"
}
```